Claire, a front-end developer, has a TypeScript script that asks an agent to run builds. She wants her own function called whenever the agent requests a shell command.

In the TypeScript Claude Agent SDK, that function is a hook callback, and she registers it in the options passed to `query()`. The `PreToolUse` event fires on a tool call request, and the `"Bash"` matcher narrows it to Bash commands:

```typescript
import { query, HookCallback } from "@anthropic-ai/claude-agent-sdk";

const myCallback: HookCallback = async (input, toolUseID, { signal }) => {
  console.log(input);
  return {};
};

for await (const message of query({
  prompt: "Your prompt",
  options: {
    hooks: {
      PreToolUse: [{ matcher: "Bash", hooks: [myCallback] }]
    }
  }
})) {
  console.log(message);
}
```

The empty object makes no decision, so normal permissions apply. On Claude Code v2.1.314 or later, this matcher also runs for Monitor commands, which the callback can deny but not approve.